**Costs rose after a model upgrade**

A tutoring app moved to a newer Claude model and kept its long system prompt untouched. Cost per session went up while answer quality looked the same.

Dated prompt text is a likely cause. Prompts written for an older model make a newer one over-work. In Anthropic's support-desk evaluation, prompts carried over unaudited cost noticeably more per ticket on the newer model, with no change in accuracy. The audited versions were cheaper and, in one migration, more accurate as well.

The remedy is a prompt audit, a review of prompts, skills and tool descriptions for text aimed at the earlier model. The `/claude-api` skill's `prompt-audit` subcommand performs it and produces a report and a proposed diff. The developer can then test the revised prompt against the app's eval. An audit can be skipped when the prompt surface is small and was audited recently.